A logistics company built its own shipment-tracking service with a custom MCP server in front of it. Mei, who administers Claude for the company's Slack, opens **Add a connector**, doesn't find the service, and tells the dispatch team they will have to keep copying tracking data into the channel.

The list is not the limit. Claude Tag can be given access to a tool that isn't in the **Add a connector** list, and that includes a custom MCP server. Connectors are the systems Claude can reach and the credentials it uses for each, and an organization's own APIs are among the examples.

An Owner or a Claude Tag admin configures Claude Tag connectors, which apply per scope. An MCP server in Mei's personal claude.ai or Claude Desktop account would not be part of the channel's configuration.